`MountPath` is how the C# and Go SDKs spell the mount path field of a file resource in Claude Managed Agents (beta). Java and PHP write it `mountPath`, and Python writes it `mount_path`. The field chooses where the file appears under the session's uploads directory, and it can be left out in any language. Since it is optional, the uploaded file should carry a descriptive name that lets the agent identify it. This Python resource omits the field:

```python
{"type": "file", "file_id": file.id}
```